**The four "Possible 400 error" models**

Claude Fable 5.1, Claude Opus 5.5, Claude Sonnet 5.5, and Claude Haiku 5.5 carry the mark "Possible 400 error." All four have preserved thinking and run the prefix check, which fails when content ahead of a resent thinking block has changed or a block between others was left out or moved. When a request fails it and the beta setting `prefix_mismatch_behavior` is unset, there are two cases: the API rejects the request with a 400 error, or it returns no error.